Priya maintains an internal ticketing server that Claude reaches over an MCP tunnel. One of the CA certificates attached to that tunnel is no longer used, and she wants a script to take it out of service.

The Claude API's Tunnels API has an endpoint for this job, Archive Tunnel Certificate:

```
POST /v1/tunnels/{tunnel_id}/certificates/{certificate_id}/archive
```

Her script fills in the tunnel's ID and the certificate's ID, then sends the request with this header:

```
anthropic-beta: mcp-tunnels-2026-06-22
```

That header is required, because the Tunnels API is in research preview and may change without a deprecation period. Once the call succeeds, the certificate is no longer in the set Anthropic trusts for that tunnel. If it was the last non-archived certificate, the tunnel rejects MCP traffic until Priya adds a new one.